`key-policy.json` is the file in which you save the key policy before creating a key for customer-managed encryption keys (CMEK) on Claude Platform on AWS with the AWS CLI. The command reads it through `--policy`. Replace `<REGION>` with the key's region, which is the same region as the workspace:

```bash
aws kms create-key \
  --region <REGION> \
  --description "Anthropic CMEK" \
  --key-usage ENCRYPT_DECRYPT \
  --policy file://key-policy.json
```

From the output, copy `KeyMetadata.Arn`. The person who adds the key in Claude needs that ARN.